Each of Nomvula's scripts passes its own checks, yet as her team's tester she wants to see the plugin's startup step do its job in realistic surroundings. For Claude Code hooks, the scripts that run on events, the advanced reference of plugin-dev's hook-development skill (anthropics/claude-plugins-official) recommends integration tests that exercise the full hook workflow.

```bash
# integration-test.sh
#!/bin/bash

# Set up test environment
export CLAUDE_PROJECT_DIR="/tmp/test-project"
export CLAUDE_PLUGIN_ROOT="$(pwd)"
mkdir -p "$CLAUDE_PROJECT_DIR"

# Test SessionStart hook
echo '{}' | bash hooks/session-start.sh
if [ -f "/tmp/session-initialized" ]; then
  echo "✓ SessionStart hook works"
else
  echo "✗ SessionStart hook failed"
fi

# Clean up
rm -rf "$CLAUDE_PROJECT_DIR"
```

The test points `CLAUDE_PROJECT_DIR` at a temporary directory and sets `CLAUDE_PLUGIN_ROOT` to the current one. It pipes `{}` into the SessionStart hook script and judges success by whether the expected file, `/tmp/session-initialized`, was created. Afterward it removes the test directory.